The organization IP allowlist in the Claude Console, released in beta on November 5, 2026, refused requests to covered services when they came from an address not on the list. An organization could enter IPv4 addresses, IPv6 addresses, or CIDR ranges, with a ceiling of 1,000 per organization. Its stated purpose was to limit where a leaked API key could be used. The refusal applied to covered services only.